A platform engineer has a troubleshooting helper agent that she is thinking of having the main agent call like any other tool, and she wants a worked record of that kind of change. Anthropic's `anthropics/single-agent-loop-kit` repository has one in `examples/support-desk/example-run/as-tool/`.

That folder records a second run on the made-up Tamberwick Home support desk. It was made a day after the first recorded run of 2026-10-08, and it used seventeen tasks, where the first run used twelve. It has a fresh baseline of its own, and its change is the `diagnostics` subagent called as a tool. The first run made only the returns fold; the as-tool change was run later, on its own. The folder has its own `README.md`, which is where she should start. Like the rest of `example-run/`, it is meant to be read after doing one's own audit.